Is opening a few sample files too much to do before asking for guidance? A developer whose agent writes subtitle-format converters needs a rule that separates looking around from real work.

Anthropic's suggested timing block for the advisor tool draws that line. The tool (beta, header `advisor-tool-2026-03-01`) lets an executor model consult a stronger advisor model, and the block tells the executor:

```text
Call advisor BEFORE substantive work — before writing, before committing to an interpretation, before building on an assumption. If the task requires orientation first (finding files, fetching a source, seeing what's there), do that, then call advisor. Orientation is not substantive work. Writing, editing, and declaring an answer are.
```

Locating sample subtitle files and fetching a format description count as orientation, so they come first. The advisor call follows. Writing the converter, editing existing code and declaring an answer all wait until after it.